`safeguards_storage` and `transcripts_storage` must name the same bucket when a platform turns on Enterprise Frontier Safeguards (EFS) in a workspace already linked to a customer's user profile. Both fields go in one Claude Admin API request, and that request also turns off Anthropic Human Review. If the response is `baa_confirmation_required`, create a new linked workspace in the Claude Console instead. This procedure is for workspaces that are not on Legacy zero data retention (Legacy ZDR).